**The `"__hidden"` tag as a soft delete**

`"__hidden"` is a tag value commonly used with `tag_session()` in the Claude Agent SDK for Python (v0.1.51 and later) to soft-delete a session. The transcript file stays on disk, so its data remains recoverable. Hiding is the app's job: it has to skip these sessions itself while looping over `list_sessions()`.

```python
from claude_agent_sdk import list_sessions, tag_session

project_dir = "/path/to/project"
tag_session(session_id, "__hidden", directory=project_dir)

visible = []
for s in list_sessions(directory=project_dir):
    if s.tag == "__hidden":
        continue
    visible.append(s)
```